**`client.beta.organization.api_keys.update()` and key status**

Calling `api_keys.update()` with `status="inactive"` deactivates an API key in a Claude Console organization. It is an Admin API method in the Anthropic Python SDK (`anthropic>=1.1.0`) and requires an admin credential. The change can be undone by setting `status="active"`, although the key fails requests from the moment it is deactivated. Archiving a key is different: it cannot be reversed.

```python
key = client.beta.organization.api_keys.update(key.id, status="inactive")
# Turn it back on:
key = client.beta.organization.api_keys.update(key.id, status="active")
```